**What happens to two `user` messages in a row?**

Two or more back-to-back messages from the same role are merged into one turn by the Claude API. In the array below, the two `user` entries count as a single `user` turn, and neighboring `assistant` entries would be treated in the same way. An alternating `user` and `assistant` pattern is the format on which Claude models are trained. The merging applies to the conversational turns supplied in the request's `messages` parameter.

```json
[
  {"role": "user", "content": "Hello there."},
  {"role": "user", "content": "Can you explain LLMs in plain English?"}
]
```